# Self-check: what to do when connector review can't proceed

These exercises cover sign-up from your connector, which lets Claude offer **Continue with Claude** in a dialog box to people who add a connector. It is part of Signing in with Claude, a prerelease Beta Service that might not be suitable for production use. "The app" is the OAuth app behind the live server.

**1. Name the two ways a connector review request can be halted.**

It can be canceled after it was submitted, or blocked from being submitted in the Claude Console. Cancellation follows a change to the app that starts a review. Blocking follows from a data setting on the Console organization, a customer-managed encryption key being one example.

**2. A connector had an open request yesterday and reads Not approved today. What is worth checking?**

Check whether someone changed the app in a way that started an app review. Such a review sends the request's connectors back to **Not approved** or **Test link only**. If that happened, request the connector review again once the app's review has ended.

**3. Which organization settings prevent submission in the Console?**

Examples are zero data retention, HIPAA readiness and a customer-managed encryption key. An organization with such a setting doesn't submit connectors in the Console and contacts Anthropic support instead.

**4. True or false: both cases are solved by waiting and then submitting again.**

False. Only the canceled request is handled that way, by a new request after the app's review ends. A Console organization with zero data retention or a similar data setting can't submit connectors in the Console, so its next step is Anthropic support.